Two teammates try the same release-notes plugin in Claude Code. For Benedikt, the install is refused outright. For Shanice, the plugin installs but stays switched off. The plugin needs another plugin to be present, and they suspect that both symptoms share a cause.

They do. A Claude Code plugin can declare dependencies, meaning other plugins it needs. When a dependency can't be satisfied, the plugin can fail to install, or it can install and stay disabled. Most of these messages reach you at one of two moments:

* **During install**: the refusal comes back as the install's error message, so Benedikt already has his explanation on screen.
* **When the plugin loads**: the **Errors** tab of the `/plugin` panel shows the problem.

Shanice therefore starts a session, types `/plugin` and opens **Errors**. Running `claude plugin list` in her shell also prints load-time dependency messages.